**Q: We never set `desktopHome` in our third-party Claude Desktop deployment. That means the opening view stays the same, right?**

Not necessarily. Claude Desktop v4.29.0 (2026-10-27) changed an unset `desktopHome` in third-party (3P) deployments to open Unified Claude at launches after 12:00 PM PT on November 10, 2026. It made one exception: with Cowork on, a set `chatSessionRetentionDays` without an equal `coworkSessionRetentionDays` keeps the current view.

The same release made `chatTabEnabled` and `chatAdvancedFileAnalysisEnabled` have no effect where an unset `desktopHome` with Cowork on starts to open Unified Claude.

Version 4.4212.0 (2026-10-29) added a breaking change for the same cutoff: an unset `desktopHome` reads as `standard`, and Unified Claude opens with Cowork on, even where `coworkTabEnabled` is `false`.